A workflow builder lets customers drag a Claude step onto a canvas and pick any model. Its developer found out which reasoning modes each model allows by firing test requests and recording the failures in a spreadsheet.

The Models API reports this directly. Read `capabilities.thinking.types` for a model to learn which `thinking` types it supports, and check each key by itself instead of inferring one type from another.

Keep the error handling, because a supported type can still be rejected for another reason, such as the request's effort level. Claude Haiku 5.5 is an example: `{"type": "disabled"}` turns thinking off at `low`, `medium`, and `high` effort, and the same value returns a 400 error at `xhigh` or `max`. The builder should validate the type and the effort setting together.